**Q: Some of my Claude API refusals show the credit token as `null`, and others don't have the field at all. Same problem?**

They point to different causes. In fallback credit (beta), the token is what a retry on a fallback model redeems after a refusal.

An absent field is fixed on the first request: send the `fallback-credit-2026-07-01` beta on it. A field that is present but `null` most commonly means that the request read nothing from the cache. That is the usual cause, not the only condition that decides whether a refusal carries a token.

For the refusal that you're handling right now, the action is identical in both cases: retry without a token.